Comparing an Agent Skill's `source` directly to `"custom"` or `"anthropic"` works only while Claude API requests send the `skills-2025-10-02` beta header. Without it, the field holds an object such as `{"type": "custom"}`, and the check belongs on `source.type`. The same migration touches code that shows a Skill's label or looks up its newest version. The label moves out of `display_title` and into `display_name`, and the newest-version pointer moves out of `latest_version` and into `latest_version_id`.